**I assumed the asic_mcp__ tools in the InfoTrack plugin for Claude only deal with organisations. Is there nothing for individual people?**

That assumption is mistaken, because the InfoTrack plugin also has three `asic_mcp__` tools for individuals. Two of them are order tools, one for an individual lookup and one for an individual extract, and the third is a fetch tool for an individual extract order:

```
asic_mcp__order_individual_lookup
asic_mcp__order_individual_extract
asic_mcp__fetch_individual_extract_order
```

These three share their prefix with the plugin's five organisation tools, which brings the number of `asic_mcp__` tools on InfoTrack's Claude marketplace listing to eight.